Budget pauses are what happens to dynamic workflow runs when a Claude Managed Agents (beta) session reaches its session budget, the spending cap set at creation. The runs pause at that point, and two actions bring back the ones that the budget paused: raising the budget or removing it. When raising it, remember that `max_list_cost.amount` is in cents, so `"500"` is $5. A resumed run sends `workflow_run.status_running` again after a pause at the budget.